Grace is debugging a tool on her local MCP server, written with the MCP Python SDK and used from Claude Code. She adds a line inside the tool and watches her terminal, but nothing appears:

```python
print("Searching rooms")
```

The cause is how the server communicates. Calling `mcp.run()` starts it over stdio, short for standard input and output. Claude Code starts the server as a program on the same computer, and the server answers through its standard output, the same place where Python's `print()` writes. That output goes to Claude Code instead of her terminal, so printed text on a local MCP server usually isn't seen. On a stdio server, only MCP messages can go to standard output.

Grace removes the `print()` call and switches to Python's `logging` module, which writes each line to standard error.